**If a long Claude conversation pauses eight times in total, spread across many turns, would the "5 resumes" guard in the Go sample loop kill it?**

Only if more than five of those pauses come in a row. The Claude Go SDK's sample manual tool loop counts `pause_turn` responses, which occur when a server-side tool reaches its iteration limit, and it resets the count after any response that isn't paused:

```go
pauses := 0 // declared before the for loop

// inside the loop, after appending resp.ToParam()
if resp.StopReason == anthropic.StopReasonPauseTurn {
    pauses++
    if pauses > 5 {
        log.Fatal("turn still paused after 5 resumes")
    }
    continue
}
pauses = 0
```

Eight scattered pauses pass without trouble as long as no unbroken run exceeds five. The sixth consecutive paused response stops the program.